**Q: I've heard that once you learn one feature in the Zoom Meeting SDK for Windows, the rest follow the same shape. Is that accurate?**

Yes, according to the partner-built Zoom plugin's Windows Meeting SDK skill, which describes a universal three-step pattern that it says works for all features. First, get the feature's controller, a singleton, from the meeting service. Second, implement the feature's event listener, following the observer pattern, with all of its required methods. Third, register the listener with `SetEvent()` and call the controller's methods. With audio, where `MyAudioListener` derives from `IMeetingAudioCtrlEvent`, steps one and three look like this:

```cpp
IMeetingAudioController* audioCtrl = meetingService->GetMeetingAudioController();
audioCtrl->SetEvent(new MyAudioListener());
audioCtrl->MuteAudio(userId, true);
```